**We generate thousands of SQL queries with Claude and can automatically test each one. Does that change how we should spend?**

It opens two savings. For high-volume work with outputs you can check, try Claude Haiku 5.5 first; it is the lowest-cost of the newest models Anthropic measured.

The second uses the effort setting. Run every task at `low` effort, check the results, and re-run only the failures at `high`. In Anthropic's internal, directional tests, this cost about 40% less than running everything at `high`, with the same pass rate. Both options depend on having tests or a verifier, and you should confirm the saving on your own queries.